**Who executes a custom tool in Managed Agents? (Rust)**

The client does. An agent in Claude Managed Agents (beta) requests the tool through an `AgentCustomToolUse` event, and your Rust code performs the work. A request whose permission evaluated to `Allow` needs no confirmation step: pass the name and the `serde_json::Value` input to your implementation, then report the `String` it produces with `user_custom_tool_result`. Add the JSON crate with `cargo add serde_json`.

```rust
// UserEvent = BetaManagedAgentsEventParams; run_custom_tool is your function
let run = |id: &str, name: &str, input: &serde_json::Value| {
    let output: String = run_custom_tool(name, input);
    let event = UserEvent::user_custom_tool_result(id, output);
    events.send(EventSendParams::builder().session_id(&session.id).events([event]).build())
};
// for evaluated_permission == Some(Allow):
run(&call.id, &call.name, &call.input).await?;
```